**Canvas video that doesn't display in the Zoom Video SDK for Web**

Video rendered to a canvas won't appear if the canvas came from `document.createElement('canvas')` and was never inserted into the DOM. The working form starts from a canvas already on the page, fetched for example with `document.getElementById('my-canvas')`, and then runs `await stream.renderVideo(canvas, userId, 640, 360, 0, 0, 3)` on the media stream. This rule matters only where canvas rendering can't be avoided, since the Zoom Video SDK for Web directs apps to `attachVideo()` and has deprecated the method involved, `renderVideo()`.